After the Claude API answers with an error response, the unique ID to quote to support is available on the error that the Anthropic SDK produced. Three languages expose it through a method call: `requestId()` in Java, `getRequestID()` in PHP, and `request_id()` in Rust. TypeScript code reads `requestID`, C# and Go code reads `RequestID`, and both Python and Ruby use `request_id`.